On some self-hosted Claude Managed Agents servers, the standard host-allowing steps for beta workload authorization grants can open other hosts. To find out first, make an API call that lists agents and look for its `/v1/agents` `request` line at `info` level. Status `200` without a `workspace` field means proceed. No line, or a different status, calls for correcting the call or log level and retrying. The signal not to follow the steps is the `workspace` field; that case falls under the rules for `config.mcp.allowed_hostnames` in your release archive's documentation.